A theater company's developer reads the `#costumes` channel and sees a reply mode in the response. A stagehand picked it in Slack shortly after adding Claude. The developer concludes that the channel is customized and that its identifier is safe from being swapped.

The Claude Tag API (beta, Claude Enterprise organizations only) counts differently. Setting a channel up again in claude.ai while read-only mode is off can replace its record and `slch_` ID, but only when two conditions both hold. The channel was set up with no settings, for example by Claude's first use, by adding Claude in Slack, or by a request with no settings. And nobody has since stored a setting on it or attached a Claude Tag Bundle.

A reply mode chosen in Slack doesn't count as stored, even when a read returns it. Neither does the model that a code channel starts with. So `#costumes` remains replaceable.